**Fetching an environment from the shell with an Anthropic API key**

With an API key stored in `ANTHROPIC_API_KEY` and an environment's ID stored in `ENVIRONMENT_ID`, a single curl command retrieves that environment straight from the Claude API. The key follows the word `Bearer` in the `Authorization` header, alongside the version header `2026-10-21` and the beta header `managed-agents-2026-04-01`:

```bash
curl https://api.anthropic.com/v1/environments/$ENVIRONMENT_ID \
    -H 'anthropic-version: 2026-10-21' \
    -H 'anthropic-beta: managed-agents-2026-04-01' \
    -H "Authorization: Bearer $ANTHROPIC_API_KEY"
```

This command invokes the beta endpoint named Get Environment, `GET /v1/environments/{environment_id}`.